A property manager clicked "Reject" when the maintenance agent asked to dispatch a plumber, and the dispatch function ran anyway. The developer confirms that a `user.tool_confirmation` with `result: "deny"` was sent, then notices that the project's SDK dependency hasn't been updated in a long time.

The app relies on the Claude Managed Agents session tool runner, `client.beta.sessions.events.toolRunner`, a beta-namespace helper that executes allowed custom tool calls and sends back their results. An older version of this runner can run a call that was denied. The runner should be used with the latest Anthropic TypeScript SDK, published as `@anthropic-ai/sdk`, so the developer moves the dependency to the latest release.

The upgrade doesn't change the division of work. The app's own event loop still answers each `agent.custom_tool_use` event whose `evaluated_permission` is `"ask"`, and the runner still handles execution.